# Questions and answers: finding, attaching and removing Claude Tag bundles

These answers cover the Claude Tag API, a beta for organizations on a Claude Enterprise plan. A bundle is a set of items that Claude needs, such as credentials and domain entries, which you attach to a Slack channel. The paths below follow `https://api.anthropic.com/v1/organizations/claude_tag`.

**Why does `GET /bundles` show only 20 bundles?**
Twenty items is the default for lists. Take `next_page` from the response and send it as the `page` parameter to get the following page.

**How do I create or rename a bundle?**
`POST /bundles` creates one. `POST /bundles/{bundle_id}` changes its name, description or instructions, and `GET /bundles/{bundle_id}` reads those fields.

**Can a script delete a bundle?**
No. You delete a bundle in claude.ai.

**Which channel ID goes into the attach request?**
The Claude Tag `id`, which starts with `slch_` in this example, and not the ID that Slack displays. The body for `POST /bundles/{bundle_id}/targets` is:

```json
{
  "type": "slack_channel",
  "slack_channel_id": "slch_011CZkZmRt4vNq8sHbYw2KdX"
}
```

**Where does that `id` come from?**
Look it up with Slack's own workspace and channel IDs as query parameters, and read the `id` from `data` in the response:

```bash
curl \
  "https://api.anthropic.com/v1/organizations/claude_tag/slack_channels?slack_workspace_id=T01ABCD2EFG&slack_channel_id=C05HJKL6MNP" \
  -H "x-api-key: $ANTHROPIC_API_KEY" \
  -H "anthropic-version: 2026-10-21" \
  -H "anthropic-beta: experimental-claude-tag-2026-10-21"
```

The name `slack_channel_id` appears in both requests with different values: Slack's `C05HJKL6MNP` in the lookup, and the Claude Tag `id` in the attach body.

**The lookup returned an empty `data`. What now?**
Set up the channel first, and then repeat the lookup.